**Replicant MCP's Tools Compared by Name**

Replicant MCP, a server that brings Android development tools to Claude over the Model Context Protocol (MCP), ships 14 tools. Its Claude marketplace listing counts them across 6 categories and presents the set as covering complete Android development automation. The table below sorts the tools by the area that their names point to, which is a reading aid and not the listing's own category scheme.

| Area | Tools | Count |
|---|---|---|
| ADB and emulator | `adb-device`, `adb-app`, `adb-logcat`, `adb-shell`, `emulator-device` | 5 |
| Gradle | `gradle-build`, `gradle-test`, `gradle-list`, `gradle-get-details` | 4 |
| User interface | `ui-query`, `ui-action`, `ui-capture` | 3 |
| Other | `cache`, `rtfm` | 2 |

The ADB and emulator row is the longest. ADB stands for Android Debug Bridge, and four tools start with `adb-`, ending in device, app, logcat and shell. The fifth, `emulator-device`, is the only tool whose name starts with `emulator-`.

Gradle, the build system, also lends its name to four tools. They end in build, test, list and get-details, so the `gradle-` and `adb-` prefixes are equal in number and together account for eight of the 14.

Interface tools form a smaller group of three, ending in query, action and capture. The last two, `cache` and `rtfm`, are the only tools in Replicant MCP whose names contain no hyphen.